**Q: I've heard Anthropic's nonprofit webinar includes an AI policy template that fits on a single page. Is that correct, and how long does it take to get one finished?**

That's correct. The webinar "Claude for Nonprofits: An Admin's Guide to Data Handling and AI Policy" presents a one-page AI use policy template. It sorts uses into three groups: what is encouraged, what is off-limits, and what needs asking first. On timing, the session shows how to get the policy drafted and signed in a week. The process it describes begins with an easier way to gather staff input.